**Planning one review integration across models and clouds**

A media-monitoring company calls the Messages API in three places: directly on the Claude API, through Claude Platform on AWS, and through Claude Models on Google Cloud (Anthropic managed). It uses `claude-opus-5-6` for analysis and `claude-haiku-5-5` for tagging. The architect wants software to handle the flagged-message cases that Anthropic sends, and asks whether coverage depends on model or platform.

The Safety Cases API, part of the Compliance API, lets a team's own tools list Safety Cases, read their flagged messages, and respond. It's in beta on every model, and it covers the Messages API on all three of those platforms. Both of the company's models are included.

The plan should record the beta status everywhere. It should also allow for platform differences in message reads: on the AWS and Google Cloud platforms, an organization can send 40 reads per minute, and reads must omit the `anthropic-user-profile-id` header.